Weaker-than-usual answers with no error message can look like a hidden model swap, but in Claude Code the explanation is usually conversation state. A context window near capacity or an outdated `CLAUDE.md` file are examples of things that affect responses. Unannounced changes of model version are not something Claude Code does, although it can switch to a fallback model in defined cases, which show up as a transcript notice or in `/model`.